A training data end date of July 2025 identifies Claude Haiku 4.5. If a user asks this model about an event from September 2025, the answer may not contain accurate information, because the event happened after the model's knowledge cutoff. That term refers to the date where a Claude model's training data stops, and for Haiku 4.5 anything later than July 2025 may be unknown.